**Q: Can I roll out a slimmer `system` prompt and a shorter `tools` list to Claude API conversations that are already running?**

Where your harness allows it, apply edits to `system` or `tools` to new conversations only. A conversation in flight pays when they deploy. Its prompt cache restarts. On models that run the preserved-thinking check, which compares the conversation as sent, the thinking blocks in its history also become invalid. Anthropic's Preserved thinking page lists those models.

If you can't limit the rollout to new conversations, count both effects as costs of the deployment. For tools, one form stays valid: declare them up front and mark the rarely used ones with `defer_loading`, so tool search loads their definitions only when needed.